An engineer supporting a fund accounting team is asked to reword the standing instructions for a reconciliation agent. The agent runs both as an installed plugin and as a deployed service, and she wonders whether she has to make the change twice.

In the anthropics/financial-services repository she makes it once. Each named agent has its own plugin folder, where `<slug>` is the agent's short name:

```
plugins/agent-plugins/<slug>/
├── .claude-plugin/plugin.json
├── agents/<slug>.md
└── skills/
```

The file `agents/<slug>.md` is the canonical system prompt: one source behind two wrappers, the Claude Cowork plugin and the Claude Managed Agent template. `.claude-plugin/plugin.json` carries the plugin's metadata. The `skills/` folder holds bundled copies synced from `vertical-plugins/`, so the originals of those skills live elsewhere, and skill edits belong in `vertical-plugins/`.